During the lunch rush, a food truck network's client checks ingredient stock for its agent and posts the answer, but the request times out. The developer hesitates to retry, fearing that the first attempt went through and a duplicate would confuse the agent.

Retrying is the right move in a Claude Managed Agents session (beta, header `managed-agents-2026-04-01`) with async tools, where the agent keeps working while tool calls are open. A call keeps waiting until it has a result, so giving up leaves the stock check unanswered. A second result has no effect on the call, which makes the duplicate harmless.

The client should send the `user.custom_tool_result` event again whenever the request fails with a network error, a 429 or a 5xx status. It resends the result it already has and doesn't run the stock check a second time.